# Where settings and prompts live in the claude-quickstarts computer-use demo

Settings in the computer-use-best-practices project of the claude-quickstarts repository are referred to through an object called `cfg`, as in `cfg.image_prune_strategy` or `cfg.enable_autocompaction`. That object is an instance of the `Config` dataclass, and both are found, together with the prompts and derived sets, in the top-level file `constants.py`. Anyone who wants to write `CU_CONFIG` overrides has a template to start from, and that file is `config.example.toml`.